# Questions and answers about what month-end-prep flags

**What does the skill check?**
Month-end-prep, a skill in Anthropic's small-business plugin (anthropics/knowledge-work-plugins on GitHub), reconciles a MYOB, NetSuite, QuickBooks, Xero or Zoho Books ledger against settlements from PayPal, Shopify, Square and Stripe. It raises transactions needing attention, suspicious duplicates and missing receipts, then writes a plain-English P&L narrative and exports a close packet of an xlsx file plus a one-page PDF.

**Can an owner ask for the flags alone?**
Yes. Direct use is intended only for the reconciliation alone, without a forecast refresh or distribution. Sample requests include "flag the duplicates and missing receipts," "what's missing from the books," "just reconcile, no packet," and "write the P&L narrative for this month."

**What counts as needing attention?**
Each ledger's own signal decides. For QuickBooks it is the Needs Review flag and uncategorized lines, meaning those marked "Uncategorized" or "Ask My Accountant" or left blank. For Xero it is bank lines that remain unreconciled at month end. For Zoho Books it is the `uncategorized_transactions` count on each bank account.

**What happens to those items?**
The skill has Claude state how many there are and list them so the user can resolve them in the ledger. Moving on with items still open requires the user to say "skip for now" explicitly.

**Is every settlement difference flagged?**
No. A settlement deposit whose amount and date agree with the ledger's bank deposit line within 2 days is marked reconciled. A gap below 0.50 is put down to rounding or a fee and only noted. At 0.50 or above, the item is flagged along with the delta amount. These thresholds are in the business's own currency.